**Which port links the two tunnel containers, and how do they find each other?**

Port 8080. The MCP tunnels quickstart for Claude Platform (research preview) runs two tunnel containers, a proxy called `mcp-proxy` and `cloudflared`. The proxy config sets `listen_addr: ":8080"`, and the cloudflared command targets the same port:

```yaml
cloudflared:
  command: tunnel --no-autoupdate run --url http://localhost:8080
  network_mode: "service:mcp-proxy"
```

That excerpt shows the second half of the answer too: `network_mode: "service:mcp-proxy"` attaches the `cloudflared` service to the proxy's network, and the URL it is given uses `localhost`. Don't confuse 8080 with 9000, which is the port of the sample MCP server that the proxy routes to.